**Linking an unlisted MCP server to a personal Claude account**

Free, Pro, Max, and Ultra users connect a remote Model Context Protocol (MCP) server themselves, with a limit of one on Free. Read the security and privacy guidance, then:

1. Visit claude.ai/customize/connectors.
2. Select **Add**, then **Add custom connector**.
3. Provide the URL and any requested name, then click **Continue**.
4. Review the name and sign-in settings, keeping what Claude marked **Detected** unless the server's documentation disagrees, and add credentials.
5. Click **Add**.
6. If **Connect** appears, click it and sign in when prompted.

The server is now a custom connector on your account.